**An `output_config` override that four SDKs skip while streaming**

Giving a fallback model its own `output_config` works on streamed Claude requests only in some languages. In TypeScript, C#, Java, and Ruby, a streamed retry after a refusal takes two fields from the entry, `model` and `speed`, and no others. Python, Go, and PHP carry over the complete entry. Check which group your SDK belongs to before relying on per-model settings in the fallback list of the client-side refusal fallback middleware, which is in beta.